**Q: What has Spring.new's CTO said about Vertex AI performance?**

Samuel Stankiewicz, CTO of Spring.new, said that "Vertex AI improves every day in terms of tokens per second. It's amazing." He is quoted in Anthropic's customer story, which says infrastructure performance influenced the company's decision to use Claude on Google Cloud's Vertex AI. Spring.new lets business teams build custom applications from natural language prompts, and the story describes a responsive user experience as essential for natural language-to-app workflows. Performance and scalability is one of the three reasons it gives for the company's selection.